Dana has just been made operations lead at a mid-sized distributor. Each department keeps its own document of prompts to paste into Claude, and she wants one package per role that she can also inspect before recommending it.

A Claude plugin fits this need. A plugin bundles the skills and connectors for a role into a single package, where skills are the instructions for a workflow and connectors link Claude to the team's tools. Anthropic publishes pre-built plugins for roles like Sales, Finance, Legal, and Marketing, and each comes with skills for that role's common workflows.

Inspection is straightforward, because a plugin is a folder of plain-text instruction files. Dana can read any of them to see exactly what a skill will do. The pre-built skills are generic templates at first, so she should plan to customize them for each team.